**My Zoom Video SDK app on iOS gets a token error on join. I'm assuming the token just expired, so I only need to check the expiry, right?**

Expiry is only one of several things to check. The iOS troubleshooting guide in the Zoom plugin (`partner-built/zoom-plugin` in Anthropic's knowledge-work-plugins repository) asks you to validate three properties when a join fails with a token or auth error: who issued the token, when it expires, and whether it is paired with the correct Video SDK key. It then adds a second check, which is that your backend and your iOS app use the same environment and project credentials. A fresh token with a valid expiry still leaves the issuer, the key pairing and the credential match unverified.